Ken is used to typing a slash command in his terminal to make Claude Code spin up a scripted fleet of agents. He is now porting the task to Python and is hunting for the equivalent switch.

The feature is dynamic workflows, in which Claude writes a JavaScript orchestration script that the runtime executes. The interactive Claude Code CLI adds a keyword trigger and an `/effort ultracode` mode for it, but from the Claude Agent SDK a plainly worded request is all that is needed. Claude treats a direct request such as "use a workflow to…" as an opt-in to orchestration-as-a-script instead of turn-by-turn work.

Ken writes, for example, "Use a workflow to triage these bug reports," and allows the `Workflow` tool in `allowed_tools`. He also needs `claude-agent-sdk` 0.2.90 or later, which bundles Claude Code v2.1.154 or later.